Kwame supervises a help desk and has a one-paragraph instruction that sorts incoming tickets. It returns a label, but his agents want to know why that label was chosen.

Anthropic's coding solutions page shows a prompt-improvement example that starts from a prompt like his:

```
Classify all customer support tickets into the most relevant category. Here is the list of categories to choose from: {{CATEGORY_LIST}} Here is the content of the support ticket: {{TICKET_CONTENT}}
```

The double-braced names are template variables, placeholders for the category list and the ticket text. Asked "What would you like to improve?", the user answers, "Please include a rationale for the classification." The short prompt is then rewritten into a longer, structured one. It keeps both variables and adds a role, steps, and a response format that includes reasoning.